An engineering manager keeps other items on the page where his plugin tracks outstanding work, and he worries that saving a link there will disturb them. Claude for Manufacturing skills are told to make a narrow edit to that Open work page. They write a dashboard's line in the `## Dashboards` block the first time the dashboard is created, and replace it if a run has to create a new one, using:

```
put --block "Dashboards" --entry "<title>"
```

Written this way, no other line or block changes. If the Open work page cannot be written in that session, the skill is to report the URL and say *"The link was not saved to your Open work page: [reason]."* A lookup by the dashboard's title will still find it next time.